The quick setup of Claude Code for GitLab CI/CD (currently in beta) is the fastest way to get started and has two steps. First, go to **Settings** → **CI/CD** → **Variables** in GitLab and add `ANTHROPIC_API_KEY` as a masked variable, marking it protected as needed. Second, add one Claude job to the project's `.gitlab-ci.yml` file. This path uses the Claude API as the provider.